### Project tags in the Anthropic PHP SDK

Project tags became available through the Admin API in version 1.20.0 of the Anthropic PHP SDK, released on 2026-12-10. That release also extended the usage and cost reports in two ways. Reports could be filtered and grouped by Project tag, and they could be filtered and grouped by claude.ai Project. PHP code that works with Project tags, or that breaks down usage and cost along either dimension, needs anthropic-sdk-php 1.20.0 or later.